**Withheld instructions leave no marker**

Withheld instructions are a member's `conversation_preferences` and `cowork_global_instructions` that the Claude Compliance API user preferences endpoint (beta, Claude Enterprise organizations only) declines to return. The endpoint treats such a member as having no instructions. The default response omits them, and `include_unset=true` lists them with `null` in both fields. Saving new instructions later changes nothing about this. The response gives no way to distinguish withheld from unset, so neither an absent member nor a `null` proves that no instructions exist.